When one busy integration on a Zoom account sends many API requests, the account's other apps can feel the effect. An account upgrade works the same way in reverse, raising the ceiling for every user and app together. The rate-limits reference of the Zoom plugin, kept in Anthropic's knowledge-work-plugins repository, gives the reason: the limits are shared across the whole account, because Zoom's rate limits are per-account.